**Q: I keep seeing an "Elastic" entry in the Claude plugin marketplace. What actually is it?**

It is a plugin for Claude, listed in the plugin marketplace on claude.com, aimed at people building with the Elastic stack. The listing describes it this way: "Elastic plugin for Claude - skills, MCP servers, and a telemetry mod for building with the Elastic stack." So it bundles three kinds of component. The skills cover tasks such as onboarding an Elastic Cloud organization and writing Elasticsearch queries. The MCP servers are connections to Elastic's own hosts. The third component is a telemetry mod. The listing page has an "Add to Claude" link.